Moving an agent product from the Claude API to Claude Platform on AWS, or to Claude Models on Google Cloud (Anthropic managed), keeps per-user credential registration available at the same release status. On each of the three, the status is beta and the coverage is all models. The capability in question is vaults, which let sessions reference stored credentials by ID, and it is reached through the Managed Agents API.